**Test plan for a service that starts Claude Managed Agents sessions**

The service under test builds a resource list and creates sessions in a cloud environment with the TypeScript SDK. Resources are the files, GitHub repositories and memory stores attached to a session.

```ts
const session = await client.beta.sessions.create({
  agent: agent.id,
  environment_id: envId,
  resources: [
    { type: "file", file_id: file.id, mount_path: "/data.csv" }
  ],
});
```

**Case 1: invalid file.** Pass a `file_id` that is wrong. Expect the problem to surface from `client.beta.sessions.create`, because resources are resolved during creation. Error handling therefore belongs around this call.

**Case 2: unreachable repository.** Attach a GitHub repository that cannot be reached. Expect the same timing: the create call reports it, and nothing waits until mid-run.

**Case 3: no seed events.** Run the call above, which has no `initial_events`. Expect a registered session and nothing else. No work has begun and no sandbox has been provisioned. The sandbox comes up when the session first needs it, so the test must not wait for agent activity after creation.

**Case 4: file count.** Give the list builder 999 files and then 1,000. It should accept the first list and refuse the second, as 999 file resources is the per-session maximum.

**Case 5: memory store count.** The service attaches `type: "memory_store"` resources so that memory persists from one session to another. The builder should allow 8 and refuse a ninth.

**Case 6: several repositories.** Attach two repositories. The builder must allow this, since multiple repositories per session are supported.

Self-hosted environments need a separate plan, because resource mounting and memory stores behave differently there.